A developer who pulls last month's report by project or project tag twice may see different rows the second time. That is normal for Claude Platform's Usage and Cost Analytics API, a beta that uses the header `analytics-usage-cost-2026-08-24`: no set date makes a month final. Two signs that look like proof of completeness are not proof. One is rows that sum to the total. The other is a refresh time later than the end of the month, which the response carries in the `data_refreshed_at` field.